Before an organization can receive near real-time QoS telemetry from Zoom, it needs a Business or Enterprise Zoom account, an add-on subscription and a configured webhook endpoint; having an internal dashboard system is recommended as well. The add-on in question is QSS, Zoom's Quality of Service Subscription, and these requirements are set out in the QSS monitoring guide of the partner-built Zoom plugin in Anthropic's knowledge-work-plugins GitHub repository.